A university's IT administrator wants a dashboard that shows the Zoom apps on the account and which staff members have asked for each one. His first version can look up a single app but has no call for producing the list.

He needs the admin version of the read permission. According to the classic OAuth scopes reference in the Zoom plugin for Claude (anthropics/knowledge-work-plugins), the scope `marketplace_app:read:admin` is described as "View marketplace app information for the account". It covers the same five APIs as `marketplace_app:read`: getting information about an app, getting a user's app requests, validating an app manifest, exporting an app manifest from an existing app, and getting webhook logs.

It then adds two more, List apps and Get an app's user requests. Those two supply the dashboard's app list and the requests per app, so he requests `marketplace_app:read:admin`.